**Exposing the MCP Inspector beyond loopback**

A backend that can spawn processes should not end up on a network by accident. The MCP Inspector has such a backend, and out of the box it listens only on the loopback address `127.0.0.1`. Treat any move away from that default as an intentional choice, and keep authentication enabled however the Inspector is hosted. In practice, this means never setting `DANGEROUSLY_OMIT_AUTH` where anyone but you can reach the instance.